**We locked down marketplaces and turned off sideloading in Claude Code, so homemade skills and agents can't load anymore, right?**

They still can. Neither `strictKnownMarketplaces` (the marketplace allowlist) nor `disableSideloadFlags` (the block on single-run sideload flags) covers skills and agents kept in a home directory or in a repo's `.claude/` folder. To block those, add `strictPluginOnlyCustomization` to managed settings:

```json
{
  "strictPluginOnlyCustomization": ["skills", "agents"]
}
```

Several kinds keep loading after that. Claude Code still loads bundled skills, built-in agents, skills and agents from the managed policy directory, and skills and agents from plugins. The one exception among plugins is skills-directory plugins, whose skills and agents are not in the group that keeps loading.